**Two services, two SDK languages, one Claude Haiku 5.5 retry list?**

*We have two backends written with different Anthropic SDKs, both streaming from Claude Haiku 5.5. I checked which refusals get retried for one of them. Can I reuse that answer for the other?*

Check the second SDK separately. Client-side fallback is the SDK feature that retries a refused request on another model. On Claude Haiku 5.5 it retries only some of the refusals in a stream, and the Client-side fallback reference lists those refusals for each SDK, so read the entry for every SDK that you ship.

Both backends still need their own handling for a Messages API stream that finishes with `stop_reason` `"refusal"`. Server-side fallback, the retry inside the API, can't fill the gap, because Claude Haiku 5.5 doesn't offer it.